# How much memory for eight uploads at once?

A land surveying firm's developer is choosing container sizes for a service that vets files uploaded to Claude. She expects eight simultaneous uploads at the maximum size, multiplies by 30 MiB, and assumes compression will leave room to spare.

Inference hooks (Claude Enterprise organizations only) send each upload covered by a file check, a beta feature, to her AI security server as a file frame. Requests aren't compressed, so there is no saving on the wire. A frame with content carries the file in base64 and is about a third larger than the file, so the default 30 MiB size limit can yield a frame of about 40 MiB. Eight of those come to roughly 320 MiB of request bodies, not 240 MiB.

The estimate matters only when content is sent. A file frame without content is small.